Seven models versus four: that is the gap an AWS customer meets when comparing routes for the compaction and preserved thinking beta, where thinking in kept turns can hold after the API summarizes older messages. The smaller list belongs to Amazon Bedrock. The three extra models are Claude Sonnet 5.6, Claude Opus 5.6 and Claude Fable 5.2, so using this beta with any of them on AWS means choosing Claude Platform on AWS.